The stage-lighting console at a small theater accepts cues from an agent, and its developer wants one function that answers a single question: fire this cue or not?

Each cue is a custom tool call in Claude Managed Agents (beta), meaning the application executes it. The call's `evaluated_permission` value gives the permission outcome, and exactly two cases justify running it: the value is `allow`, or it is `ask` and the application approved the call. A `deny` never runs. Both permitted cases share an exception: a call that closed before being run, such as after an interrupt, is skipped. In Python, with `approved` and `closed` tracked by the application itself:

```python
def should_run(evaluated_permission, approved, closed):
    if closed:
        return False
    if evaluated_permission == "allow":
        return True
    return evaluated_permission == "ask" and approved
```